A teleprompter app streams speech notes from `claude-mythos-5-1`, using one buffer both for the screen and for the stored message. After an unfinished answer is picked up, the presenter sees lines that already scrolled past.

The app relies on Resumable Messages (Claude API beta, header `resumption-2026-10-08`), and a stream can include deltas, the small pieces of a content block, that are marked `replayed: true`. The fix is to treat display and assembly separately.

For the screen, skip a delta with `replayed: true` when that output has already been shown. A replayed delta whose output was never displayed isn't a duplicate, so the condition matters.

For the stored block, skip nothing. Build it from every delta, including the replayed ones. Two buffers, one filtered and one complete, meet both rules.